**Create requests versus continue requests for adding the wait tool**

A create request is where the wait tool gets declared on a message thread in the Claude Messages API, because a continue request can't send `tools`. If a thread was started without the wait tool and a request fails with `a request with a running or late result needs an entry for the wait tool`, the conversation must be replayed in a new create request whose `tools` include the wait tool.